Hiding Claude Code's bundled skills, workflows and built-in slash commands from the model has been an option since version 2.1.169. That release offered two ways to do it. One is to use the environment variable `CLAUDE_CODE_DISABLE_BUNDLED_SKILLS`. The other is to use the matching Claude Code setting, which is named `disableBundledSkills`.